Web fetch, URL sources, and MCP servers can fail for a program that brings its own API key and calls the Claude API from within a Claude Code session behind the self-hosted Agent Proxy. Even after the organization that owns the key has been allowed through the proxy, these features stay disallowed, so the program needs to run somewhere outside the session. The symptom to recognize is status 400 with a message beginning `Requests sent from a sandbox with restricted network access`, and this kind of call is one of its possible causes.